**Q: My Claude project has a huge pile of documents. What happens when it gets too big? Do I need to flip a setting or tell Claude which file to read?**

Neither is required. As project knowledge approaches the context window limit, Claude automatically switches to Retrieval Augmented Generation (RAG). In this mode it stops loading everything at once. It searches the project's files and retrieves only what is relevant to your question, without needing you to say which file to look at.

RAG expands the project's capacity by up to 10x while maintaining response quality. You may notice a visual indicator that the project is RAG-enabled, but the experience should feel the same: you still upload documents, chat with Claude and get context-aware responses.